**Total beginner here. I have a Claude API key and want to try a request from my terminal. Where does the key go? In the URL, or somewhere in the JSON?**

It goes in an HTTP header named `x-api-key`, which is how a raw request to the Claude API authenticates. The header's value is the API key itself. Export the key as a shell variable, then reference it with cURL's `-H` flag:

```bash
export ANTHROPIC_API_KEY="your-api-key"

curl https://api.anthropic.com/v1/messages \
  -H "Content-Type: application/json" \
  -H "x-api-key: $ANTHROPIC_API_KEY" \
  -H "anthropic-version: 2026-10-21" \
  -d '{
    "model": "claude-opus-5-6",
    "max_tokens": 16000,
    "messages": [{"role": "user", "content": "Hello"}]
  }'
```

Keep double quotes around the `x-api-key` line so that your shell substitutes the variable's value. If your key is scoped to the whole organization, this request also needs an `anthropic-workspace-id` header.